**What `/<name>` runs when a synced skill shares the name**

`/<name>`, typed in the Claude Code terminal when a skill synced from claude.ai has the same name as another command, runs the other command. Commands that take precedence in this way include a built-in command, a bundled skill (one that ships with Claude Code), a skill at any local level, and a file in `.claude/commands/`. The synced skill is run by its full name instead, such as `/anthropic-skills:pdf`.